**Listing block types and typing content for beta messages in TypeScript (Claude API)**

Ruling out strings used to be enough before calling `.map` on a beta message's content. In `@anthropic-ai/sdk` v1, which uses API version `2026-10-21`, the remaining value may be `undefined`, so ask whether it is an array:

```typescript
// Before
const types =
  typeof message.content === "string" ? [] : message.content.map((block) => block.type);

// After
const types = Array.isArray(message.content) ? message.content.map((block) => block.type) : [];
```

When a variable only ever holds user or assistant content, indexing the union as `BetaMessageParam["content"]` drags `undefined` into its type. Annotate it with `BetaMessageContentParam`.